A lost keep-alive request, one of the `max_tokens: 0` calls that hold a 5-minute prompt cache warm, can let the cache expire. Anthropic's test client for Claude Fable 5.2 waited 30 seconds for each and never retried. It abandoned 3 of 886, all in the cells with 45-minute pauses, and each time the following keep-alive request had to write the prefix again. Counting the two affected sessions moved the 45-minute keep-alive mean from $0.65 to $0.73, which is $0.20 above the 1-hour cache.